**From JSON response to Python attribute: one model record in two views**

The Claude Models API describes a model with the same structure whether it is called over raw HTTP or through the Python SDK. The HTTP request for Claude Opus 4.8 is:

```bash
curl https://api.anthropic.com/v1/models/claude-opus-4-8 \
  -H "x-api-key: $ANTHROPIC_API_KEY" \
  -H "anthropic-version: 2026-10-21"
```

Its JSON body has the keys `id`, `display_name`, `max_input_tokens`, `max_tokens` and `capabilities`. For this model `max_input_tokens` is 1000000 and `max_tokens` is 128000. Within `capabilities`, `image_input`, `structured_outputs` and `effort` are all marked as supported, and the effort levels `low` and `max` are among those flagged as supported. The thinking entry nests one level further:

```json
"thinking": {"supported": true, "types": {"enabled": {"supported": false}, "adaptive": {"supported": true}}}
```

Claude Opus 4.8 therefore supports thinking through the `adaptive` type, while the `enabled` type is unsupported.

In Python, each nested JSON key becomes an attribute. If `m` is a model object from the SDK and `caps` is its non-`None` `m.capabilities`, the checks map as follows:

| Feature | Python expression |
|---|---|
| Vision | `caps.image_input.supported` |
| Adaptive thinking | `caps.thinking.types.adaptive.supported` |
| Structured outputs | `caps.structured_outputs.supported` |
| Context management | `caps.context_management.supported` |

The JSON view tempts developers to write `m["capabilities"]["image_input"]`, as they would after parsing the body into a dictionary. The SDK object does not allow it. All of its fields are typed attributes reached with dots, `capabilities` among them, and square brackets raise `TypeError`.